# Transcript rows in Claude Code mods

A mod is a Claude Code plugin made of a manifest, a `hooks.json` file that points to the code, and the code file itself. Among the things a mod can draw is a row, which is a line added to the transcript in the terminal after the latest message. The row holds its position while the conversation continues, and Claude doesn't see it. The call that creates one, `$.ui.place`, requires Claude Code v2.1.314 or later.

Getting a row on screen is split into two steps. First the mod calls `$.ui.place` with an `id`. Then it supplies the content at the `Placed` render site. A render site is a place where a mod can draw, and Claude Code fires the `ui.render` event each time it is about to draw one. The mod's hook for that event returns what to show.

The `id` is a name that the author invents, such as `build-status`:

```javascript
await $.ui.place({ id: 'build-status' })
```

It can be 1 to 64 characters long and is made of letters, digits, `_`, or `-`. Every row that the mod has in the transcript needs an `id` of its own.

A row is not permanent. It goes away in three cases: the conversation ends, the user rewinds past the row, or the conversation is compacted outside fullscreen rendering. Resuming with `--resume` doesn't restore it. To show the row after any of these, the mod calls `$.ui.place` again.